**Finding out how much Anthropic reviewed a Claude connector**

Someone about to connect a tool to Claude often wants to know who built it and whether Anthropic has examined it. Claude answers the review question with one of three labels, named Verified, Community and Custom. The place to browse connectors and see this review information is the Connectors Directory, which carries both Anthropic's own connectors and those from outside developers, each marked with the amount of review it has had.